A vendor of gym-management software lets fitness studios generate class descriptions with Claude, and the model runs on the vendor's Azure subscription. A developer finds the self-serve steps for linking a cloud account in Anthropic's Verification Portal and assumes that they fit.

They don't fit here. When your own customers use Claude through your product on Claude in Microsoft Foundry, don't link the Azure subscription yourself. Your Anthropic account team links your Foundry organization instead, so the developer's next action is to contact that team.

One other case also falls outside the self-serve portal steps. To get Enterprise Frontier Safeguards (EFS) or zero data retention (ZDR) on Amazon Bedrock, you start the link from AWS. If this vendor later wanted either on Bedrock, it would begin there, or, for ZDR for its own company's use, by asking its account team how to start.